**If a script generates the page, is held-out data safe to embed?**

*My hillclimb session for a Claude API app never reads transcripts directly. A script builds the results page. So the script can embed test-split transcripts and the session stays blind, yes?*

Using a script is right, but the conclusion doesn't follow. The session that proposes changes reads no transcripts itself, which is why the page is built by a script. That session still opens the finished page to check it, and at that moment it reads whatever the script embedded. Held-out content placed in the HTML therefore leaks just as it would by opening the file. Have the script write links to test-split transcripts, artifacts and judge explanations, with none of their content in the page.